Some code that works with the Claude API needs an identity that belongs to the program and not to a human being. In a Claude Console organization, such an identity is called a service account. Whether the code uses a service account key or Workload Identity Federation, a service account is what it acts as.